**My Agent Skill's scripts folder is undocumented. What should Claude be told about each one?**

Three things: the script's name, a short purpose, and the exact command. An Agent Skill's instructions can collect these under a "Utility scripts" heading, as this PDF example does:

````markdown
## Utility scripts

**analyze_form.py**: Extract all form fields from PDF

```bash
python scripts/analyze_form.py input.pdf > fields.json
```

Output format:
```json
{
  "field_name": {"type": "text", "x": 100, "y": 200},
  "signature": {"type": "sig", "x": 150, "y": 500}
}
```

**validate_boxes.py**: Check for overlapping bounding boxes

```bash
python scripts/validate_boxes.py fields.json
```
````

The entry for `analyze_form.py` adds a sample of its output, showing that each field has a type and `x`/`y` values. The `fields.json` file that it writes is the same filename passed to `validate_boxes.py`, which checks for overlapping bounding boxes.